Unchecked URLs and signed-in accounts are the two exposures to deal with before an SDK toolset driver (beta, Anthropic Python and TypeScript SDKs) touches a browser that isn't throwaway. For accounts, run with a browser profile that isn't logged in anywhere whose data or actions you'd withhold from Claude. For URLs, know that the SDK checks none of them by default. Checking begins only when you write a URL policy.